**Q: We turned off plugin publishing in our Claude Enterprise org last week, and now the queue of pending requests looks empty. Did we wipe them?**

They're hidden, and they stay hidden until publishing is turned back on. That's how the **Off** value of the **Publishing** setting works on both Team and Enterprise plans. While it's selected, members can't publish to the organization, the **Publish to org** option doesn't appear for them, and requests that were already waiting drop out of view. To see those requests again, have an Owner or Primary Owner change **Publishing** under **Policy** in **Organization settings**. On Enterprise, a member whose custom role includes managing the organization's libraries can also make the change.